**Q: I want Claude to answer when someone tags it, but I don't want automatic reviews on our PRs. Is the installer all-or-nothing?**

You can take one workflow without the other. During `/install-github-app` in Claude Code, choose **Set up GitHub Actions workflows**. The workflow list then offers two items: the `@claude` mentions workflow and the pull request review workflow. Deselect whichever you don't want, which in your case is the review workflow. The list doesn't appear if the repository already has a `claude.yml` file, because an update prompt takes its place.

You can also skip workflows altogether for now. Declining the workflow setup ends the process with only the Claude GitHub App installed, and you can run `/install-github-app` again later.